**The newly-hired contractor analogy for Claude**

The newly-hired contractor is the mental picture Anthropic recommends for anyone designing a prompt, that is, a set of written instructions, for its AI model Claude. The comparison points to what Claude is missing at the start: like a contractor who has just been brought on, it has no context about the user, the task, or the organization. A prompt written with this picture in mind tells Claude very specifically what it is being asked to do.